**Comparison: Patterns 5, 6 and 10 of the math-olympiad verifier patterns**

The math-olympiad plugin in Anthropic's claude-plugins-official repository gives its tool-free verifier a file of mental checks, `verifier_patterns.md`. Three of those checks deal with a theorem or function being used where it does not apply.

| | Pattern 5 | Pattern 6 | Pattern 10 |
|---|---|---|---|
| Title | "Outside the hypothesis class" | "Divergent sum behind analytic continuation" | "Same keywords, different theorem" |
| Trigger | An example is claimed to satisfy a theorem | A divergent-looking sum is "bounded by ζ(s)" or similar | A cited theorem has the right words but the fit feels off |
| Procedure | Write the hypothesis verbatim and check inclusion from scratch | Evaluate the bounding function at the boundary of the claimed range | State exactly what the proof needs and what the theorem gives |

Pattern 5 distrusts labels and re-derives hypotheses from the definition. It warns about near-synonyms: "bounded" versus "bounded on the line", and "entire" versus "analytic on a domain". In its example, a theorem requires f to be analytic in a full disk around 0, and a natural boundary on the imaginary axis blocks the application.

Pattern 6 rests on the point that a sum's analytic continuation is not the sum. Finding a pole or ∞ at the boundary shows that the original sum diverges, regardless of the continued function's values elsewhere. That disposes of "Σ 1/n ≤ ζ(1)", since ζ(1) is a pole.

Pattern 10 compares pointwise with averaged, uniform with a.e. (almost everywhere), and finite with asymptotic. Its outcome can go either way. The weaker version is sometimes enough, which closes a gap. At other times the gap is real, as when "Fourier decay ⇒ bound" is invoked for a pointwise estimate although the decay theorem needs curvature that is available only on average.